`add-contacts` is one of the seven skills in Contact Manager for GoHighLevel, MakeBox AI's plugin for Claude. It adds a single new GoHighLevel contact or a small pasted list of them. The details can come, for example, from a business card, an email or notes. Before adding anyone, the skill checks for people who already exist.